**Our tools return tiny results. Is it silly to let the Claude API break my prompt cache just to drop a few hundred tokens?**

That situation is what `clear_at_least` addresses. Tool result clearing (`clear_tool_uses_20250919`, in the context editing beta with header `context-management-2025-06-27`) invalidates cached prompt prefixes whenever it clears content. Setting `clear_at_least` defines a minimum number of tokens per activation, which helps determine whether clearing is worth breaking the cache. It has no default, so you must add it yourself:

```python
{
    "type": "clear_tool_uses_20250919",
    "trigger": {"type": "input_tokens", "value": 30000},
    "clear_at_least": {"type": "input_tokens", "value": 5000},
}
```

Be aware of the consequence: passing the `trigger` no longer guarantees a clear. With this Python entry, if the API can't remove at least 5,000 tokens, the strategy isn't applied at all.